Skills and memory files, the saved instructions Claude draws on in Claude Cowork, often contain corrections that an earlier model needed. Anthropic warns that when these old corrections are carried forward, they can constrain a new model. Its recommendation is to revisit the setup by asking Claude Fable 5 to run an audit with this prompt: "Go through my skills and saved memory. Which still fit, and which were written for an older model?"